`description`, a parameter set when creating a Claude Managed Agents memory store (public beta), has the model as its reader. The text is handed to the agent so that it knows what the store contains, and it should be written with the model in mind, not for human readers. A memory store is a collection of text documents that persists across sessions. A Python example:

```python
store = client.beta.memory_stores.create(
    name="User Preferences",
    description="Per-user preferences and project context.",
)
```